**Post-deployment monitoring of Claude content moderation**

Post-deployment monitoring of a Claude content moderation system involves two best practices. The first, analyzing moderated content, means keeping track of the types of content being flagged in order to identify trends and potential areas for improvement. The second, continuous evaluation, means regularly assessing performance with metrics such as precision and recall. Data from that evaluation is used to refine three things iteratively: the moderation prompts, the keywords and the assessment criteria.